The first draft of a crossword-clue generator submits a request to its agent and only then starts listening for the answer. That order creates a race condition in Claude Managed Agents (beta): a session's event stream delivers only events emitted after it opens, so whatever the agent emits between the two calls never appears on the stream. The fix is to open the stream first and send second. With the Python SDK, that means moving the `send` call inside the stream's `with` block:

```python
with client.beta.sessions.events.stream(session.id) as stream:
    client.beta.sessions.events.send(
        session.id,
        events=[
            {
                "type": "user.message",
                "content": [{"type": "text", "text": "Write clues for these ten words"}],
            },
        ],
    )
    for event in stream:
        print(event.type)
```

The stream is now open before the `user.message` event sets the agent working, so the events that follow are delivered on it.